A computational chemist helping her team with single-cell work has already found the trouble: the graphics toolkit on the machine and the one her deep-learning library expects are different versions, so training never reaches the card. Now she needs the command that brings them into line.

The scvi-tools troubleshooting guide in Anthropic's bio-research plugin handles a CUDA mismatch by reinstalling PyTorch with the build that matches the system's CUDA. It gives one command for each of two versions:

```bash
# For CUDA 11.8
pip install torch --index-url https://download.pytorch.org/whl/cu118
# Or, for CUDA 12.1
pip install torch --index-url https://download.pytorch.org/whl/cu121
```

The two are alternatives, so she runs only one. The `--index-url` ending in `cu118` goes with CUDA 11.8 and the one ending in `cu121` with CUDA 12.1. The system version comes from running `nvidia-smi` and `nvcc --version` beforehand.